**Device-flow token of the local GitHub connector in Claude Desktop**

The device-flow token is the credential a user gets by approving access on GitHub's device-authorization page, when the built-in GitHub connector's `managedMcpServers` entry has a `clientId`. Claude Desktop on third-party inference stores it encrypted on the device. It is reused until it is revoked or until the admin changes the entry's `name`, `host`, `clientId`, or `scope`. **Disconnect** in connector settings deletes it. When GitHub issues the app tokens that expire, Claude Desktop renews the token and no new sign-in is needed.